Cloning a GitHub repository in the cloud for a Claude Code review depends on a link between two accounts: your Claude account and a GitHub account connected to it. When that link is missing, there is no GitHub account to clone with. This is how ultrareview works, and its error for the missing connection reads `Ultrareview clones <owner>/<repo> in the cloud with the GitHub account connected to your Claude account, and none is connected`.